`GCPExternalKeyConfig` is the Google Cloud form of `provider_config` in the Claude API endpoint `POST /v1/organizations/external_keys`, the method that creates an organization-owned external key config. It has two required fields: `type`, set to `"gcp"`, and `key_name`, a string with the full resource name of the Cloud KMS key.

```json
{
  "provider_config": {
    "type": "gcp",
    "key_name": "<full resource name of the Cloud KMS key>"
  }
}
```